The Porkbun MCP server, listed in the Claude marketplace, includes a group of tools for lookups and account information. They are `ping`, `check_domain`, `get_registration_requirements`, `get_pricing`, `list_marketplace`, `list_domains`, `get_domain`, `get_balance` and `get_api_settings`. Like the rest of the server's tools, they expose the Porkbun v3 API natively to AI agents.